Picsart Media Studio is a Claude marketplace plugin that creates, edits, and renders videos and images and can save results to the user's Picsart Drive. Its tool list includes two names containing "drive," along with one named for export and one named for job status:

```
picsart_media_drive_list
picsart_media_drive_save
picsart_media_export
picsart_media_job_status
```

The listing presents these tools by name only.